The customer-escalation skill in Anthropic's customer-support plugin (anthropics/knowledge-work-plugins repository) calls good reproduction steps "the single most valuable thing in a bug escalation." Its first practice is to start from a clean state by describing the starting point: account type, configuration and permissions. The second is to be specific, writing "Click the Export button in the top-right of the Dashboard page" instead of "try to export". The third is to include exact values, meaning specific inputs, dates and IDs, and not a phrase such as "enter some data".